**Q: Is a prefix match on `iss` enough for Claude Managed Agents grants? And why would I look at `tenant` at all?**

A prefix match is not enough. When you verify a workload authorization grant (a beta JWT identifying an agent in Claude Managed Agents), `iss` must exactly equal a customer issuer that you stored. A customer issuer is the Anthropic URL that identifies the organization running the agents.

Requiring the `tenant` claim to match the same customer is worth considering as an extra check. Claude Managed Agents gives every customer a unique issuer URL. Some other issuers work differently: they serve many customers from one issuer and tell them apart by `tenant`. For such an issuer, `iss` alone wouldn't tell you which customer sent the token.